The head of procurement operations has a shelf of consultant studies that all say purchase approvals get stuck somewhere, and none of them says what the new workflow should look like. She needs a proposal she can act on. Tessera AI, a Claude-powered product on the Claude Marketplace, addresses this with what its listing calls agentic process mining, an agent-driven analysis of how business processes run. According to the listing, it shows where processes break and then proposes the redesign, "not just a report." Tessera files this capability under "Know what to change." For the procurement lead, the difference from her existing studies is the second step: the output is meant to include a suggested new process as well as the finding that the old one fails.